**I've piled up a lot of old branches. Will Branchline tell me which ones are finished with, or does it only draw the graph?**

It covers both. The Branchline plugin for Claude, as described on its Claude marketplace listing, displays three things about a Git repository. The first is a branch graph marked with tags and HEAD, Git's pointer to the currently checked-out position. The second is how each branch stands against main. The third is which merged branches can go, which is the part that answers your cleanup question. All of this sits beside the chat, and the listing says Branchline never changes the repository without asking.